**Claude Security project settings in the Compliance API**

Claude Security has organization-level settings that govern how projects are created, how they overlap, and who can see and triage them. The Claude Compliance API reports changes to these settings through `GET /v1/compliance/activities`. A change arrives as an entry in the `updates` array of a `ClaudeOrganizationSettingsUpdated` activity. Each of the entries below has an optional `type` string that names the setting, plus `previous_value` and `current_value`, each an optional boolean or null.

Two settings concern the projects themselves. "Create projects" decides whether members may create Claude Security projects, and its entry type is `claude_security_create_projects_enabled`. When either value in that entry is null, the setting is not set (or was not set before the change), so its default applies. "Overlapping projects" decides whether more than one project may cover the same code, and its entry type is `claude_security_overlapping_projects_enabled`. For this setting, null in either field means that the organization has no value set and the default, off, applies.

Two other settings concern how far a member reaches within a workspace. "View all projects" decides whether members may open every project in their workspace, including archived projects and projects not shared with them. Its changes are recorded as `claude_security_view_all_projects_enabled`. "Triage all projects" builds on it: the setting decides whether members who have "View all projects" may also triage findings in every project in their workspace. Its changes are recorded as `claude_security_triage_all_projects_enabled`.

Archived projects are where these last two differ. "View all projects" includes archived projects, while "Triage all projects" excludes them.